**Self-hosted Claude Managed Agents: getting access and starting to troubleshoot**

Self-hosted Claude Managed Agents requires access, which you request by contacting your Anthropic account team. Once you operate a deployment, troubleshooting a problem such as a stalled session or a missing tool opens with a version check: confirm that you run the latest release. That check is set aside in two situations, namely when an upgrade is partway through and when a rollback is partway through.